A restaurant reservations startup has registered its Amazon S3 bucket with Anthropic through the Admin API. Its developer is now hunting for an API call that returns the infrastructure file for the AWS side.

For customer-owned storage in Enterprise Frontier Safeguards (EFS, in beta), which keeps a workspace's Sealed Safety Data in your own bucket, that file comes from the Claude Console even when the Admin API registered the bucket. The Console fills in your values. An Organization Admin does the following:

1. Opens the Data retention page at `https://platform.claude.com/data-controls/retention`.
2. Selects **Organization** at the top.
3. Clicks **Finish setup** beside the registered bucket.
4. Stops at **Create in AWS**, where the setup file and its commands appear.

The developer then runs the file in AWS. Creating the same resources another way is also allowed, provided they match the file.